**Two companies I consult for are both adding Linked billing. One was told its road to going live is shorter. What would qualify it for that?**

Most likely its billing arrangement. Linked billing, part of the Claude Platform OAuth beta, has a shorter publishing path for organizations on invoiced billing. That term covers an organization that Anthropic invoices for its API usage and that buys no prepaid credits. Its app publishes without Anthropic's review, a proven domain or a homepage, though client authentication must be set up first.

The beginning is identical for both companies. Each new app starts in testing, only listed test users can link their organizations, and the testing rules on spend caps apply. Endpoints, parameters and behavior can change during the beta.